**How can my logger tell that a pause came from `always_ask`?**

Read the `evaluation` object, whose `type` names the permission policy behind the outcome. On the Claude Managed Agents (beta) event stream, a `bash` call paused by `always_ask` looks like this:

```json
{
  "type": "agent.tool_use",
  "id": "sevt_01def...",
  "name": "bash",
  "input": {"command": "pip install -r requirements.txt"},
  "evaluated_permission": "ask",
  "evaluation": {"type": "always_ask"},
  "processed_at": "2026-03-25T14:01:45Z"
}
```

`evaluated_permission` holds the outcome, and `"ask"` means the call is waiting for approval. A pause under `auto` shows `"type": "auto"` with the `reason_code` `indeterminate` instead. Write the logger to tolerate an `evaluation` `type` or a `reason_code` that it does not recognize.